A former credit analyst has written down a step-by-step method that she thinks other Claude users in finance would find useful. She wants to offer it to Anthropic's public project and isn't sure where the file belongs.

Contributions to the anthropics/financial-services repository (Claude for Financial Services) go through fork, edit and pull request, and the content is markdown and YAML. Her method would be a new skill, which is added under `plugins/vertical-plugins/<vertical>/skills/`. After adding it, she runs this script:

```bash
python3 scripts/sync-agent-skills.py
```

The script propagates the skill to any agent that bundles it. The step exists because skills are authored once in the vertical plugins, while each agent is self-contained and carries a synced copy of the skills that it needs.